A vending-machine operator is upgrading two agents and wants no surprises. The restocking agent should keep using only its one approved helper. The pricing agent works alone and consults a second model.

Moving a Claude Managed Agents agent (beta) from `coordinator` to `multiagent_20261001` enables workflow runs and self-defined subagents by default. Either stays off when the migration update itself disables it. The restocking agent's block does both:

```json
{
  "multiagent": {
    "type": "multiagent_20261001",
    "subagents": {
      "type": "enabled",
      "predefined_agents": [
        { "type": "agent", "id": "agent_01J8XkN5uT3vHpLqRfWdY2" }
      ],
      "inline_agents": { "type": "disabled" }
    },
    "workflows": { "type": "disabled" }
  }
}
```

The pricing agent can't copy this with an empty list, because disabling `subagents.inline_agents` with no agents listed fails with a 400 error. An agent that has an advisor and no subagents sets `subagents` to `{"type": "disabled"}` instead. It also resends its `advisor` setting and disables `workflows` in the same update.